**Q: How do I start a vendor AI contract review in the ai-governance-legal plugin?**

Call the vendor-ai-review skill as `/ai-governance-legal:vendor-ai-review` and give it a vendor name or attach the contract. The skill, which lives in Anthropic's anthropics/claude-for-legal repository, shows this example:

```
/ai-governance-legal:vendor-ai-review openai-enterprise-agreement.pdf
```

Its description also lists the requests it is meant for. It says to use the skill when a user attaches vendor AI terms or says things like "review this AI agreement", "check OpenAI terms", "vendor sent an AI addendum" or "is this AI contract okay". The phrase "what did we agree to with [vendor]" is on that list as well.